With `--api-key-stdin`, the Claude Platform `ant` CLI takes an API key that you pipe to the command and uses it in place of the usual key for that single run. Piping a credential also matters for profiles, the named sign-ins that `ant` stores. The latest version of `ant` has request rules covering `--profile` and credentials, `--profile` and the base URL, signed-out profiles, and profiles that don't exist. Those rules apply only when no key or token is piped to the command.